**Computer use tool: writing task prompts**

The computer use tool on the Claude API gives Claude screenshot, mouse and keyboard control of a desktop that your application runs. Supported models, such as Claude Opus 5.5, perform better with it when the task is well defined and each step has explicit instructions. When a task or UI interaction repeats, put example screenshots and the tool calls of successful outcomes in the prompt. Problems that keep recurring, and tasks you know about ahead of time, can be addressed with explicit tips or instructions in the system prompt.